**When the email address is missing**

Lena's feature-flag service looks up callers by email. Most Claude Code sessions get through, but some crash her handler because the address isn't there.

The sessions come from a Claude Code self-hosted environment (public beta on Team and Enterprise plans), and her service reads the JWT from `CLAUDE_CODE_SESSION_ACCESS_TOKEN`. In that token, `act.email` holds the creating user's address only when one was recorded at session creation. A session dispatched from the CLI can lack it, and sessions created by the organization's service identity omit it.

The fix is to stop requiring the address. Lena keys her records on `act.sub`, which is `user:<id>` or `agent:<id>`, and reads `act.email` only when it is present and she needs something to display. In Python with PyJWT, where `payload` is the verified output of `jwt.decode`:

```python
act = payload.get("act") or {}
key = act["sub"]
display_email = act.get("email")  # may be None
```